Why would a well-formed tool answer get a 400 from Claude Managed Agents (beta)? One cause is timing. Agents in a multiagent session work in separate threads, and the server can refuse a `user.custom_tool_result` that reaches it after it has archived the thread that issued the call. For a client following dynamic workflow runs, this is no reason to stop: record the refusal and continue reading the event stream. The Python SDK surfaces it as `anthropic.BadRequestError`, so catch that exception around `client.beta.sessions.events.send` and log its `error.message`.